**There's a row in my chat tag report whose value begins with `anthropic:unknown`. We never defined that. Who's causing it?**

That text shows up when a member's Claude app sends a value matching none of the values defined for the tag. The Usage and Cost Analytics API (beta, header `analytics-usage-cost-2026-08-24`) then displays a `tags.claude_apps` value, the field for chat and session tags, that starts with `anthropic:unknown`.

To track it down, change your request in two ways. Filter by the text as it appears in the row, and replace the tag grouping with a grouping by `actor`. The resulting rows tell you who to ask for the right value.